Automatic deletion of idle sessions in Claude Desktop on third-party (3P) runs in the background and removes whole sessions. If a session is running or open on screen, the app skips it until a later pass. On a device that gets its configuration from a server, deletion of idle sessions stops shortly after the app loses contact with that server.